Step 9.9, "Fraud score", of the made-up Acme Insurance manual in the desk_agent eval (anthropics/claude-cookbooks) scores a claim with the indicator table in manual section 5.1. Only indicators that the claim file supports are counted. It fixes two date conventions. Day counts are calendar days between two dates, so June 1 to July 1 is 30 days. A window of N months ending on the date of loss starts on the same calendar day N months earlier and runs up to the day before the date of loss.